**What do I search for in Google Admin to find the Claude Console app, can any admin approve it, and is it instant? (Claude Models on Google Cloud, Anthropic managed.)**

Search by client ID. For the Claude Console app of Claude Models on Google Cloud (Anthropic managed), enter this value after clicking **Configure new app**, then click **Search**:

```text
713353885684-ipfv4m15r2hpjl35kb76napu1lghk3mc.apps.googleusercontent.com
```

The person who allows the app has to be an administrator with the **Service Settings** privilege in the Google Admin console, so check for that privilege first. Don't count on an immediate result either. The change can take up to 24 hours to take effect, and a user who retests soon afterward might still be blocked.